**Q: My plugin's MCP config looks fine to me and I'm itching to publish. Is there anything I should run first, and with what tools?**

Test the integration before publishing; that is an explicit best practice in the plugin-dev plugin's mcp-integration skill for Claude Code. It names two testing tools. The `/mcp` command shows the Model Context Protocol (MCP) servers, including plugin-provided ones, so you can verify that yours appears. Debug logging is the other:

```bash
claude --debug
```

In those logs, the skill suggests looking for connection attempts, tool discovery, authentication flows and tool call errors. It also advises handling connection errors and tool errors gracefully, and it counts skipping error handling among the things not to do.